**`BetaInferenceDataPrivacyCreateParam`**

`BetaInferenceDataPrivacyCreateParam` is an object in the Claude platform's beta Workspaces API. It specifies where the Workspace's retained inference data goes, where its transcript copies go, and whether Anthropic's human review applies. One rule governs its members: none of them can be null. A caller who has no value for a member should omit that member instead.